Which settings does a video tool need when a file of frames says nothing about itself? An archivist at a language school asks this while scripting playback for lesson recordings saved as raw YUV files from the Zoom Video SDK. The raw video capture example in the partner-built Zoom plugin (anthropics/knowledge-work-plugins) lists four key FFmpeg flags. `-video_size WxH` gives the frame dimensions, and these must match the captured frames. `-pixel_format yuv420p` declares the I420/YUV420 planar format, in which the Y, U and V planes are stored one after another. `-f rawvideo` marks the input as raw video with no container. `-framerate 30` sets an assumed frame rate. They are needed because raw YUV files carry no headers. All four appear in the example's conversion command:

```cmd
ffmpeg -video_size 1280x720 -pixel_format yuv420p -framerate 30 -f rawvideo -i video.yuv -c:v libx264 output.mp4
```